**Authenticating an application without a long-lived key**

How should an application that runs Claude Managed Agents (beta) sessions authenticate to the Claude API? An API key scoped to one workspace is acceptable as the fallback, but it is a long-lived secret that can leak. Short-lived Claude API access tokens remove that exposure, so they are the first choice where you can use them. They come from Workload Identity Federation, with a rule enabled in the workload's workspace and in no other.